**What should happen if the agent never produced the report?**

*I've adapted the Claude Cookbook data analyst for Claude Managed Agents into a Python script. Is there a sensible way to handle the case where the HTML file isn't there?*

Check before downloading, and fail with a message showing what the session does have. The cookbook looks up `report.html` in the session-scoped file list and raises a `RuntimeError` naming every file it found:

```python
outputs = client.beta.files.list(scope_id=session.id, betas=["managed-agents-2026-04-01"])
report = next((f for f in outputs.data if f.filename == "report.html"), None)
if report is None:
    raise RuntimeError(f"report.html not found. Files: {[f.filename for f in outputs.data]}")
content = client.beta.files.download(report.id)
```

The Files API is in beta, and `scope_id` needs that beta header. Keep in mind that files written outside `/mnt/session/outputs/` are not persisted.